The three retries of fallback credit recovery (Claude Platform beta, header `fallback-credit-2026-07-01`) resend a refused request to another model, and they fall into two price groups. Retry one continues the partial response and retry two resends the original request. Both carry the refusal's credit token, so either one, once redeemed, is billed at cache read prices, which differ by model. Retry three carries no token: it gives up the credit and goes through at the normal price. It is skipped when server tools have run, because it would run them again.